A self-hosted sandbox is one of two places a Claude Managed Agents (beta) session can run. It lives on your own infrastructure, and you select it through the environment, which is the configuration that says where sessions run. A session here means a running agent instance working on a task. The alternative that an environment can specify is a cloud sandbox that Anthropic manages.